# The Metadata Gap at Scribd, Inc.

Metadata is the descriptive information attached to a piece of content, such as its title, description or category. On a platform built from user uploads, this information helps readers find material that is relevant to them. Scribd, Inc. offers a case of what happens when much of it is poor or absent.

Scribd, Inc. is a multinational technology company focused on the written and spoken word. Two of its products, Scribd and Slideshare, carry a massive collection of user-generated content, amounting to hundreds of millions of documents and more. Anthropic's case study of the company classifies it as a medium-sized entertainment business located in North America and names the Claude Platform as the product it uses.

When the company examined its uploads, it found that approximately 70% had low-quality or missing metadata. Descriptions were the main weakness. As a result, users had difficulty discovering relevant material on the two platforms.

Steve Neola, Senior Director of Product at Scribd, traced the gap to the creator's point of view. "When a creator uploads a document to Scribd or a deck to SlideShare, they've already done the work of creating the content," he said. "Attaching metadata like titles, descriptions, or categories is extra work for them."

The company's answer was to generate the metadata automatically. Scribd, Inc. uses Claude, Anthropic's AI model, to produce high-quality metadata for millions of user-uploaded documents. The goals are to make content easier to discover and to drive user engagement across its global platforms. According to Anthropic's case study, the Claude-generated metadata helped address the 70% of uploads that lacked quality metadata.